A line of code in a music-lesson marketplace's reporting job says: if the workspace is empty, label it "Default". After the job moved to newer endpoints, that label vanished and an unfamiliar ID took its place.

For this Claude Console organization, the beta Usage and Cost Analytics API (`/v1/organizations/analytics/usage` and `/cost`) reports the default workspace under its real `workspace_id`. The legacy Usage and Cost API sent `null` there. The job should map that ID to the label.

Two other fields move the opposite way, toward `null`. Usage that has no inference geo was marked `inference_geo: "not_available"`, and usage that has no tier was marked `service_tier: "standard"`. The Analytics API returns `null` in both cases, so string comparisons against those old values need updating.

Filtering is the exception: `inference_geos[]=not_available` continues to select the rows that have no inference geo.